**Reference: The Meeting Event Listener in the Zoom Windows Meeting SDK Example**

`MyMeetingListener` is the class that the Zoom plugin's Windows Meeting SDK guide (anthropics/knowledge-work-plugins) derives from `IMeetingServiceEvent`, the interface through which the meeting service sends callbacks to an app.

*The working callback.* `onMeetingStatusChanged(MeetingStatus status, int iResult)` switches over seven statuses:

- `MEETING_STATUS_IDLE`, `MEETING_STATUS_CONNECTING`, `MEETING_STATUS_WAITINGFORHOST` and `MEETING_STATUS_DISCONNECTING` each print a log line.
- `MEETING_STATUS_INMEETING` sets `g_inMeeting = true` and calls `SetupControllers()`.
- `MEETING_STATUS_ENDED` sets `g_inMeeting = false`.
- `MEETING_STATUS_FAILED` writes `iResult` to the error stream as the error code.

*Why controllers are set up in that case.* Controllers are the objects for audio, video and chat, returned by `GetMeetingAudioController()`, `GetMeetingVideoController()` and `GetMeetingChatController()` on the meeting service. They should be requested only after `MEETING_STATUS_INMEETING`, so the example triggers its setup from that branch. The audio part fetches the controller, confirms it is not null, joins VoIP audio and mutes the app itself:

```cpp
IMeetingAudioController* audioCtrl = g_meetingService->GetMeetingAudioController();
if (audioCtrl) {
    audioCtrl->JoinVoip();
    audioCtrl->MuteAudio(0, true);  // Mute self
}
```

*The empty overrides.* Seven more callbacks appear with empty bodies: `onMeetingStatisticsWarningNotification`, `onMeetingParameterNotification`, `onSuspendParticipantsActivities`, `onAICompanionActiveChangeNotice`, `onMeetingTopicChanged`, `onMeetingFullToWatchLiveStream` and `onUserNetworkStatusChanged`. An eighth, `onAppSignalPanelUpdated`, is wrapped in `#if defined(WIN32)`.